**`additionalContext` and `${CLAUDE_SESSION_ID}`**

`additionalContext` is what `PreToolUse` hooks became able to return to the model in Claude Code 2.1.9. `${CLAUDE_SESSION_ID}`, added in that same version, is a string substitution for skills that gives them access to the ID of the current session.

```text
${CLAUDE_SESSION_ID}
```